**Q: When I ask Claude for a process flowchart, do I just get whatever style it picks, or can I art-direct it?**

You can direct both the diagram type and the design in your prompt. The Claude Academy example for process flowcharts does this in detail. It names the type, a Sankey flow diagram (one in which band width represents volume), and then sets the look and behavior:

```
Create a Sankey flow diagram with organic curved paths. Make it screenshot-worthy with professional, bold typography and a natural color palette. Enable interactive zoom and pan with smooth Bezier curves. Apply Tufte-level information design.
```

That covers path shape, typography, color, interactivity and an information-design standard. Put instructions like these in your request when you upload the procedure document.